**Viewing and editing organization compliance settings from Rust**

An organization's compliance settings sit at one fixed address, `/v1/organizations/compliance_settings`, with no identifier in the URL. A `GET` to it reads the settings and a `POST` changes them, and in both cases the awaited result is an `OrganizationComplianceSettings` value. The Anthropic Rust SDK names the read `retrieve`, taking `ComplianceSettingRetrieveParams`, and the write `update`, taking `ComplianceSettingUpdateParams`. You reach the pair through `client.organization().compliance_settings()`.

```rust
// params: ComplianceSettingUpdateParams -> OrganizationComplianceSettings
client.organization().compliance_settings().update(params).await;
```